# Four misconceptions about declaring tools in the Claude API

**"Every entry in `tools` has a `name`."** Client toolsets do not. Computer use and browser use are each declared as a single unnamed entry that stands for a fixed set of member tools. Such an entry takes `cache_control` and `allowed_callers` directly, while `defer_loading` is chosen member by member.

**"I have to write a schema for the bash tool."** Bash and the text editor are Anthropic-schema client tools. A request identifies them through a date-versioned `type`, and the fields accepted depend on the tool.

**"My system prompt is the whole system prompt."** Supplying `tools` makes the Claude API construct a special system prompt that includes the developer's text. The order is:

1. an introduction stating that tools are available
2. formatting instructions
3. the tool definitions in JSON Schema
4. the user-specified system prompt
5. the tool configuration

The constructed prompt instructs the model to use the specified tools and gives the context the tools need to operate properly.

**"Every property in `input_schema` is mandatory."** Consider the schema of a user-defined tool named `get_weather`, described as "Get the current weather in a given location":

```json
{
  "type": "object",
  "properties": {
    "location": {
      "type": "string",
      "description": "The city and state, e.g. San Francisco, CA"
    },
    "unit": {
      "type": "string",
      "enum": ["celsius", "fahrenheit"],
      "description": "The unit of temperature, either 'celsius' or 'fahrenheit'"
    }
  },
  "required": ["location"]
}
```

Two properties are defined, but `required` lists only `location`. The `unit` string is optional, and its `enum` permits just the two values `celsius` and `fahrenheit`.